The "human baseline" check in the eval-audit-and-sweep audit checklist, from Anthropic's "Picking the Right Model" workshop, has Claude ask whether anyone has measured what a competent human scores on the task set. The checklist treats that figure as an anchor. Without it, it is hard to say whether a score of 60% is impressive or embarrassing, or whether the remaining 40% reflects model limitations or task ambiguity.